**Keeping an offline Claude Desktop install from contacting Anthropic**

Stopping the app's connections to Anthropic takes more than installing the offline `.deb`: the delivered configuration has to include the keys that turn those connections off. Put that configuration on the Linux devices ahead of the install. Editing an exported file by hand is unreliable, since Claude Desktop on third-party (3P) can ignore settings in a file changed after export. If the file comes from the in-app configuration window, set the values in that window before exporting.